**Getting and keeping the webhook signing secret**

A server that receives Claude Managed Agents notifications needs a signing secret to check the requests it gets. That value has the form `whsec_...`, and there is a single chance to copy it, because it is displayed at creation and not again. It belongs in a secrets manager, from which the handler loads it. The secret is issued during webhook registration, a step done once in the Console under Settings → Webhooks.